A startup's only lawyer is about to adjust three settings and worries about side effects in the commands she runs every week.

The `/ip-legal:customize` skill, in the ip-legal plugin of Anthropic's claude-for-legal repository, tells Claude to explain what changes downstream before confirming an edit. It gives three examples:

- Adding a trademark watch class: "`/portfolio` will include class XX in watch reports and `/infringement-triage` will route class-XX findings accordingly."
- Moving enforcement posture from aggressive to middle: "`/cease-desist` will offer cure-letter drafts as a first option for ambiguous cases instead of going straight to C&D." C&D stands for cease-and-desist.
- Adding a ship-blocker open source license: "`/oss-review` will fail reviews that include this license rather than warning."

She gets this kind of explanation after supplying the new value and before the change is written to her config.